Four Claude API keys at Leo's game studio have nearly identical names. After switching one back on, he wants to be sure that it matches the key stored in the build server's settings, and he has been guessing from creation dates.

The Enable API Key endpoint of the Claude API's beta organization API, `POST /v1/organizations/api_keys/{api_key_id}/enable`, returns a field that helps. Its example response shows the key through `partial_key_hint`, a shortened form of the key:

```json
"partial_key_hint": "sk-ant-api03-R2D...igAA"
```

Leo can compare the visible characters on either side of the `...` with the value on his build server. The same response holds the key's `id` and `name`. This call turns on disabled keys; archived or expired keys can't be restored, and a disabled Admin API key is re-enabled only in the Console.